**Two "Not eligible" labels: can I merge them into one line?**

*I'm writing onboarding notes on Claude Managed Agents and want to say "not eligible for ZDR or HIPAA, no exceptions." Accurate enough?*

The "no exceptions" part is right for only one of the two. Claude Managed Agents, a beta feature, has a pair of data handling statuses, and they differ in the details:

- **Zero data retention (ZDR):** not eligible, except for self-hosted Managed Agents under Legacy ZDR.
- **HIPAA:** not eligible, across all Managed Agents sub-features, with no exception.

Keep them as separate lines in your notes. A merged sentence would either hide the Legacy ZDR case for self-hosted Managed Agents or wrongly suggest that the same case also applies to HIPAA.